# Troubleshooting: deleting a Claude Console organization

A Console Admin who deletes a Claude Console organization in Console settings may run into one of the following situations.

**The "Delete this organization" button can't be clicked.**
The button needs a typed confirmation first. Enter "delete [your org name]" as shown in the modal, with your organization's name in place of the brackets. The button then becomes clickable, and clicking it confirms the deletion.

**A message asks you to pay a balance.**
The organization has an outstanding balance. The message appears during the deletion flow and routes you to the Billing page at platform.claude.com/settings/billing. You must pay the balance before the deletion process can move forward.

**A message tells you to contact the Support team.**
Your organization cannot be deleted via the self-service pathway, meaning the flow that an Admin completes alone in Console settings. This happens in some scenarios, and it is noted when you try to delete the organization. Contact Anthropic's Support team to have the account deleted.

**The organization was deleted by mistake.**
Contact Anthropic's Support team. Support can restore your account data within seven days of the deletion, so get in touch inside that window. After seven days the deletion cannot be reversed.